**How to redeploy an old release of self-hosted Claude Managed Agents on Kubernetes**

These steps swap the new release for the one that you ran before an upgrade. They assume prepared values files, idle cleanup turned off, and stopped clients and workers.

If a tool such as Argo CD manages the deployment, turn off its automated sync first, or it can undo your changes and restart what you stop. Keep it off until everything runs again and the tool's source matches what you deployed.

Find the server's Deployment name. Empty output means that you should check which cluster `kubectl` points to.

```bash
server=$(kubectl -n cma-server get deployment -l anthropic.com/role=server -o jsonpath='{.items[*].metadata.name}')
echo "$server"
```

1. Stop the dispatcher, which manages sandboxes, and end the sandbox pods. Repeat for each environment, with its namespace after `-n`.

   ```bash
   kubectl -n cma scale deployment cma-dispatcher --replicas=0
   kubectl -n cma wait --for=delete pod -l anthropic.com/role=dispatcher \
     --field-selector=status.phase=Running --timeout=2m
   kubectl -n cma delete pod -l anthropic.com/role=sandbox
   ```

2. Stop the servers.

   ```bash
   kubectl -n cma-server scale deployment/$server --replicas=0
   kubectl -n cma-server wait --for=delete pod -l anthropic.com/role=server --timeout=90s
   ```

3. In a second terminal, deploy the server chart from the old archive's top directory. With autoscaling, this usual command doesn't start stopped servers, so they need extra steps.

   ```bash
   helm upgrade cma-server kubernetes/server/chart --namespace cma-server -f cma-server-values.yaml --wait
   ```

4. While Helm waits, read the migration log in the first terminal. Look for the old release's number after `binary:`, and rerun the command if you see the new number. A failed migration's log disappears, so repeat step 3 if you miss it.

   ```bash
   kubectl -n cma-server logs job/$server-migrate
   ```

5. After Helm succeeds, deploy the sandbox chart for each environment, using its own Helm release name, namespace and values file.

   ```bash
   helm upgrade cma kubernetes/chart --namespace cma -f cma-values.yaml --wait
   ```